The tres-rollup-rules skill in the TRES Finance plugin for Claude Code states that most rollup rules (rules that consolidate repetitive sub-transactions into one entry per interval) are fully defined by four key fields plus `fees`. The four fields are wallet, asset key, platform and direction. A narrowing filter, such as methodIds, amount bounds, a counterparty or `subtxType`, is optional. The skill tells Claude to add one only when it sharpens a heterogeneous group, notes that many good rules use none, and singles out `subtxType` as a filter not to add reflexively.